**`DISABLE_UPDATES` on shared network storage**

`DISABLE_UPDATES` turns off Claude Code's own updates. Set it when Claude Code is installed on network storage that several machines share, and install new versions with your own tooling. Without it, an auto-update of an npm installation on one machine performs an in-place upgrade and removes the binary that sessions on other machines are running. `DISABLE_AUTOUPDATER` by itself isn't enough for this purpose, because users can still run `claude update` and `claude install`.